Yesterday Elin's Python script got a reply from Claude through her museum's Google Cloud project. Today she opens a new terminal window, runs the same file, and the client says the workspace ID is missing.

The Python SDK client for Claude Models on Google Cloud (Anthropic managed), `AnthropicGoogleCloud`, needs her project ID and her workspace ID in two environment variables. They must be set in the terminal where she runs the code, so she sets both again there:

```bash
export ANTHROPIC_GOOGLE_CLOUD_PROJECT="my-project-id"
export ANTHROPIC_GOOGLE_CLOUD_WORKSPACE_ID="wrkspc_01AbCdEf23GhIj"
```

Both values shown are placeholders. Elin uses the ID of the project her admin got ready and the workspace ID the admin passed on, which starts with `wrkspc_`. Running `echo "$ANTHROPIC_GOOGLE_CLOUD_PROJECT"` in the same terminal confirms which project the client will use.